Value shapes help you recognize the fields of a sample Security posture activity in the Compliance API Activity Feed's `data` array. The string beginning with `activity_` is the `id`, and the one beginning with `org_` is the `organization_id`. A UUID fills `organization_uuid`, the UTC timestamp `2026-10-20T15:04:00.220114Z` fills `created_at`, and the nested object is `actor`. In that sample, `directory_sync_enabled` is the `control`, `attested` the `action`, `accepted_risk` the `status`, and `org_security_control_attestation_updated` the `type`.